**A subagent inside an `--agent` session**

Consider a Claude Code session that uses `--agent` to choose an agent, and a hook (a handler triggered by a lifecycle event) that fires within one of the session's subagents. The agent name this hook receives is the subagent's type, not the `--agent` value, because the subagent's type has priority. Either condition by itself, using `--agent` or firing inside a subagent, is enough for the name to be included in the JSON input. The field holding it is `agent_type`.

```json
{ "agent_type": "security-reviewer" }
```